**Q: I'm choosing an effort level for a rule-applying job on Claude Sonnet 5.5 with structured outputs and adaptive thinking. How do the options stack up?**

For JSON tasks that need a few steps of reasoning, the variables are the effort level and whether the system prompt ends with `Think the problem through before you answer.`

- **`xhigh`:** the highest accuracy, even without the line. It uses more output tokens than `high`.
- **`high` plus the line:** accuracy close to `xhigh`, for a modest increase in output tokens.
- **`low` or `medium` plus the line:** more accurate than without it, but short of what Claude Sonnet 5.5 reaches at `high`. The line also adds more output tokens here than it does at `high`.